Leila maintains a custom Claude Code agent that reviews her team's release notes. Every time she starts it, she types the same opening request, and she would like the agent to begin on its own. Her older notes also describe a dedicated tool for checking what a background job produced, and she wonders whether that advice still holds.

Claude Code 2.1.83 touched both points. Agents can now declare `initialPrompt` in their frontmatter, the metadata block at the top of the agent's file, and that prompt is submitted automatically as the first turn. Leila moves her standard request there.

The same version deprecated the `TaskOutput` tool. The recommended way to see a background task's results is to use the `Read` tool on the task's output file path, so her notes should point to `Read` instead.